**Zoom meeting search returns little of use**

Thin or poor results from a Zoom MCP meeting search can be met by turning on the AI Companion features Smart Recording and Meeting Summary, or by searching across a wider range of dates. When the request turns out to be about recording content from after the meeting, switching to the `recordings_list` tool is the fallback. These steps are the troubleshooting guidance of the zoom-mcp skill in the partner-built Zoom plugin, found in Anthropic's knowledge-work-plugins repository.